**What does a single message look like in a Compliance API chat export?**

*New to this. I'm writing a parser for Claude Enterprise chats. Which fields should I expect per message, and can any be empty?*

Every entry in the `chat_messages` array from Get chat messages has an `id`, a `role` (`user` or `assistant`), a `created_at` timestamp and `content`, an array of blocks rather than a plain string. A message lists its files and artifacts (versioned documents the assistant wrote) in three arrays: `files`, `generated_files` and `artifacts`. Any of the three can be `null`, so check before iterating.

```json
{
  "id": "claude_chat_msg_01VnBPkLmtj7YdW5QrXKEA8c",
  "role": "user",
  "created_at": "2026-04-10T08:09:10Z",
  "content": [
    {"type": "text", "text": "Can you help me draft requirements for our new dashboard feature?"}
  ],
  "files": null,
  "generated_files": null,
  "artifacts": null
}
```